**Pasting a cited answer into the next user turn gives a 400**

New to the Claude API here. I copy text blocks from Claude's previous answer, citations included, into my next `user` message as context. On API version `2026-10-21` the request is rejected. What's wrong?

**Answer:** The role is the problem. In `2026-10-21`, a `text` block with a non-empty `citations` array in a `user` message returns a 400 error, and that includes `text` blocks inside `search_result` blocks. Remove `citations` from those blocks. Alternatively, send Claude's earlier reply back as an `assistant` message, where citations on `text` blocks are still accepted. The setting that turns citations on is unaffected, so documents and search results can keep this:

```json
"citations": {"enabled": true}
```